**Q: Hi all, I'm pretty new to this. I want to use Claude Sonnet 5.5 through the Foundry SDK in my TypeScript project. Which SDK release added that model, and what's the exact name I should type?**

The model identifier is `claude-sonnet-5-5`, written with hyphens and no dot. Anthropic added `claude-sonnet-5-5` to the Foundry SDK for TypeScript in version 0.5.0, released on 2026-09-28, and it was the single feature in that release. Check which version of the package (`packages/foundry-sdk` in the `anthropics/anthropic-sdk-typescript` repository) your project has installed. Version 0.4.0 (2026-06-18) and earlier came out before the model was added, so update to 0.5.0 or newer to have it included in the SDK.